**Applying a firewall edit without losing the runner**

After changing an address in `/etc/claude-runner-egress.nft`, Mei, a site reliability engineer at a travel company, is about to type `restart` out of habit. That file is the runner egress rule, which limits a Claude Code self-hosted runner on a Linux VM to the self-hosted Agent Proxy (public beta), and the `claude-runner-egress` systemd unit loads it.

Stopping or restarting that unit stops the runner, and the VM then has to be replaced. An edited rule is applied with a reload instead:

```bash
sudo systemctl reload claude-runner-egress
```

The reload runs `/usr/sbin/nft -f /etc/claude-runner-egress.nft` again. It also closes any direct Anthropic API access that was added to the `direct_api` set by command and not written into the file.